The Claude Science skill catalog, the library of reusable skills in Anthropic's agentic research app, is described by Anthropic as "opinionated but open." A lab has three ways to add to it. It can save any working pipeline as a reusable skill, build a custom specialist for its own methods from inside any session, or wrap an internal API once so that every future session inherits it.